**`tokens.json` and `tokens.css`**

`tokens.json` holds a brand's exact colors, text styles, spacing, and corner radius in a design system for Claude Desktop on third-party (3P) 5.11492.0 or later. Every value gets a name and a note on when to use it. `tokens.css` carries the same values as a stylesheet and also loads the fonts in designs. After editing `tokens.json`, make the same change in `tokens.css`.

```css
:root {
  --brand: #0b5fff;
  --font-sans: "Acme Sans", Arial, sans-serif;
}

@font-face {
  font-family: "Acme Sans";
  src: url("fonts/AcmeSans-Regular.woff2") format("woff2");
  font-weight: 400;
}
```